**"Deleted User", null or a service name**

Seeing `"Deleted User"` in the legacy Claude Enterprise Get Per-User Cost report means either a deleted account or a former member in an organization that hides removed users' names. A null can mean that no name was set, that a removed user's `email_address` was withheld, or that the row is a system-minted service account. Such service accounts may instead display a label like `"Claude Security"`. Other removed users still show their real full name. All of these values appear in `actor.name` on rows from `/v1/organizations/analytics/user_cost_report`.